A `user.tool_confirmation` event with `result: "allow"` approves a paused tool call in Claude Managed Agents. In the TypeScript reference custom tool loop, the client loop that answers tool calls through the SDK's beta sessions API, such an allow also ends an approval prompt that is still open for the call. The loop accepts the first processed confirmation from any sender, so the allow may come from another client.